Reading `session.error`, `agent.message` and `user.message` side by side shows a shared shape: two parts joined by a dot. These Claude Managed Agents (beta) event type strings are built that way by convention, with a domain first and an action second. The pattern is written `{domain}.{action}`, and it covers both the `user.*` events you send and the session, span and agent events you receive.